**Reading the Claude Security scan view**

A scan by the Claude Security plugin treats a possible flaw as something that passes through three steps. It begins as a *lead*, a place in the code that a researcher agent reports. As a *candidate*, it receives votes from two or three verifier agents during the Panel stage. It becomes a *finding* when the verifiers confirm it and the report lists it. Findings show when the scan ends.

The full-screen view opened by `claude-security --tui` makes this process visible. It lists six stages (Setup, Inventory, Sweep, Research, Panel and Report) and highlights the one that is running. The top of the screen gives the repository, the branch, the sandbox state and the time since the start. Panels cover agents, components, verifier votes, the scan target and the narration, and counts track files and lines read, agents, tokens, leads and candidates, as many as fit.

The map draws the code as dots. Each file is a tile, and longer files get larger tiles; in a very large repository a tile stands for a folder. Code that no agent has read is faint, lines being read now are orange, lines already read are strong, and files being searched now are blue. An agent appears as `✻`.

All three steps have marks on the map. A lead is `◆`, and a candidate is a ring or a label with an ID. An orange label with a `C` number is a confirmed candidate. A colored label with an `F` number is a finding, where red means critical, orange high, yellow medium and blue low.